**Anthropic's eligibility list as the default ZDR check**

Anthropic's eligibility list is what a Claude Platform company gets when it has no written approval from Anthropic for its own zero data retention (ZDR) eligibility criteria. The company uses it to see which of its customers ("end customers") qualify on the models the check covers. A different path applies if Anthropic told you that your end customers apply to Anthropic directly: follow "Let end customers apply for zero data retention" instead.